**Q: When does the Sentry API want a name and when does it want a number? I keep mixing them up.**

In the URL, organizations and projects go by slug, a string such as `acme` or `backend`. Issues, events, rules and members go by numeric or hex ID.

The `project` filter parameter is the special case. On endpoints that filter by project (`issues/`, `events/`, `stats_v2/`), it accepts either the numeric project ID or the slug, per current docs. The sentry-api skill's reference in Anthropic's claude-tag-plugins repository recommends passing the numeric ID anyway, for robustness across older self-hosted versions. You can fetch those IDs from:

```
GET /api/0/organizations/{org}/projects/
```